**A counter of script-made calls drops to zero after an upgrade**

Suppose a Claude API application moves its code execution tool to `code_execution_20260521` and updates its detection logic to look for that same string in responses. Its count of programmatic tool calls, meaning calls made by Claude's scripts, would stay at zero even though they continue. Response blocks do not echo the declared version and always carry the earlier tag. The fix is to test each `tool_use` block for `caller.type` equal to `"code_execution_20260120"`.